A developer who wants a saved recording from a Zoom Meeting SDK bot has to store the media in their own code. The Meeting SDK Bot (Linux) guide in the partner-built Zoom plugin states, "Persisting a recording is your job after raw data arrives." The call that begins raw recording produces no file; what it does is open access to the meeting's raw audio and video streams. That call is `StartRawRecording()` on the meeting recording controller.